An orchestra's IT contractor wrote an export loop that ends when a response comes back with zero Slack channels. The export lists 40 channels, while the staff know that Claude is set up in many more.

An empty page doesn't mark the end of a list in the Claude Tag API, which is in beta for Claude Enterprise organizations. A page of channels can hold fewer channels than the limit, or none, and still have more behind it. The signal is the cursor, a value returned as `next_page` while more pages remain.

The loop should send that value unchanged as the `page` parameter (`Page` in C# and Go) on the next request, keep the other query parameters the same, and stop only when the JSON shows:

```json
"next_page": null
```

Cursors are to be passed along as received, never parsed, modified or constructed.